An agent on a self-hosted Claude Managed Agents server has been paused, and nobody on the team did it by hand. One explanation is that a risk detection check found at least three high-risk sessions for that agent in 24 hours. The agent won't come back on its own, because an administrator has to resume it. The option behind this behavior is automatic pause. You can also pause a flagged agent manually.